**Q: In Anthropic's Cookbook example that sorts support tickets with an LLM, where does a "how do I export my data?" question end up? I'd guess it goes to the product team, since it's about a feature.**

It went to the technical team. The Claude Cookbook notebook "Basic workflows" (published December 19, 2024) demonstrates routing, a pattern in which an LLM classifies an input and picks a specialized prompt to handle it. Its customer support example offers four routes: `billing`, `technical`, `account` and `product`. In the third test ticket, titled "How to export data?", a user named Mike asks whether he can bulk export all his project data to Excel and requests the steps. The notebook's recorded output shows `Selected route: technical`, even though a `product` route focused on feature education was available.